**Which parts of the MCP Registry ecosystem belong to the Registry Working Group?**

*I want to propose a change to how Model Context Protocol servers get described and listed. Before I write anything up: does one group own all of that, or only the hosted site?*

The MCP Registry Working Group owns more than the hosted site. Four things fall under it. The first is the registry service itself. The second is the `server.json` schema, which is the standard format for describing an MCP server. The third is the registry API specification. The fourth is the sub-registry ecosystem, meaning the other registries that further distribute server metadata. A proposal about any of these goes to this group. The Server Card format and its discovery mechanism are an exception, since the Server Card Working Group owns them.